Kenji keeps his helper scripts in one folder and his client projects in others. To make Claude Code work on the right project, he has been copying the script into each project folder before running it.

The Claude Agent SDK for Python lets him state the working directory as a setting instead. The option is `cwd` on `ClaudeAgentOptions`, the object that carries the SDK's settings, and a plain string works:

```python
from claude_agent_sdk import ClaudeAgentOptions

options = ClaudeAgentOptions(cwd="/path/to/project")
```

Since his script already handles folders with `pathlib`, he can pass a `Path` object without converting it, because `cwd` accepts that too:

```python
from pathlib import Path

options = ClaudeAgentOptions(cwd=Path("/path/to/project"))
```

He then passes the object along with `query(prompt=..., options=options)`, and the script can stay where it is.